**The `mouse_move` action (`BetaComputerMouseMoveInput`)**

`mouse_move` is the computer toolset action in the Claude beta Messages API that moves the cursor to a pixel position. Its input, `BetaComputerMouseMoveInput`, has a `coordinate` array of exactly two numbers: x pixels from the left edge and y pixels from the top edge. The description limits its use: "Use this ONLY to hover without clicking; otherwise use a click action directly."

```json
{"coordinate": [120, 480]}
```